**The `order` parameter for listing Managed Agents sessions**

`order` is a query parameter of `GET /v1/sessions`, the endpoint that lists sessions in Claude Managed Agents (beta). It sets the sort direction of the results by creation time and takes one of two values, `asc` or `desc`. When a request omits it, the default is `desc`, which returns the newest sessions first. With `asc`, the oldest sessions come first.